Working at a logistics firm that runs on Google Cloud, Elif needs to see every revision of a route-planning skill. She is signed in with gcloud and is unsure where her project and workspace belong in the request.

For Google Cloud (Anthropic managed), both go in the URL. List Skill Versions, from the Claude API beta reference, is called on `claude.googleapis.com`, with the skills path following `/invoke`:

```bash
curl https://claude.googleapis.com/v1/projects/$ANTHROPIC_GOOGLE_CLOUD_PROJECT/locations/global/workspaces/$ANTHROPIC_GOOGLE_CLOUD_WORKSPACE_ID/invoke/v1/skills/$SKILL_ID/versions \
    -H 'anthropic-version: 2026-10-21' \
    -H "Authorization: Bearer $(gcloud auth application-default print-access-token)"
```

The location segment is `global`. Authentication uses a bearer token that `gcloud auth application-default print-access-token` prints at call time, so Elif fills in three variables: her project, her workspace ID and the skill ID.